More than 8 labels turns a bar chart horizontal in Anthropic's `/build-dashboard` skill (data plugin, knowledge-work-plugins repository): the test is `labels.length > 8`, so exactly eight labels stay vertical. A caller can also request horizontal bars with fewer categories by setting `options.horizontal`. In either case the Chart.js `indexAxis` option is given `'y'` rather than `'x'`. The function containing this rule is `createBarChart`.

```javascript
function createBarChart(canvasId, labels, data, options = {}) {
    const ctx = document.getElementById(canvasId).getContext('2d');
    const isHorizontal = options.horizontal || labels.length > 8;
```